**Reducing late corrections in Claude Code**

People who work in Claude Code with no set process tend to open by asking Claude to write code right away. The cost shows up afterward, as extra course-correcting later in the work. The recommended alternative has Claude gather context and produce a plan first, then write the code, with review and pushing at the end. This four-step sequence is known as the Explore, Plan, Code, and Commit workflow.